A rule given with its reason helps a model handle related choices, according to Anthropic. Someone who dislikes lists could write "NEVER use bullet points", but Anthropic rates it more effective to explain a preference for paragraphs on the grounds that flowing prose reads more easily and feels more conversational. Anthropic says the approach works particularly well with newer models able to reason about a user's underlying objectives. In "Best practices for prompt engineering for 2026," the technique is titled "Provide context and motivation."